A pull request for a genealogy agent sets Claude's reasoning allowance higher than its output cap. The reviewer flags it as a typo, yet the author says the agent runs fine on Claude Haiku 4.5 while it searches one archive after another.

The author is right, for one reason: the requests send the `interleaved-thinking-2025-05-14` beta, which lets Claude Haiku 4.5 think between tool calls under extended thinking (thinking type `"enabled"`, deprecated). With interleaving, `budget_tokens` covers all the thinking blocks of one assistant turn, so it may be larger than `max_tokens`.

Two limits remain. The budget can't exceed the model's context window, or the Claude API returns a 400 error. And without interleaving, a `budget_tokens` equal to or above `max_tokens` also returns a 400 error.